**Am I right that spoken-language interpretation and sign language are separate controllers in the Zoom Windows Meeting SDK, and that remote support and remote control are split too?**

You are right on both counts. The controller list in the Zoom plugin's architecture guide, from Anthropic's knowledge-work-plugins repository, has `GetMeetingInterpretationController()` for language interpretation and a distinct `GetMeetingSignInterpretationController()` for sign language. It likewise lists `GetMeetingRemoteSupportController()` for remote support apart from `GetMeetingRemoteController()` for remote control. All four are getters on `IMeetingService`, the meeting service. Two of them appear in the guide's code:

```cpp
IMeetingInterpretationController* interpretCtrl = meetingService->GetMeetingInterpretationController();
IMeetingRemoteSupportController* remoteSupportCtrl = meetingService->GetMeetingRemoteSupportController();
```